To reach personal settings in Claude under the layout announced on Dec 10, 2026 for Team and Enterprise plans, a user opens the profile menu. The bottom of the Organization settings menu is the place to look for another item that Anthropic moved there as part of the new menu, the one labeled Back to app.